To raise the quality of Korean product descriptions or Indonesian email replies from Claude, a developer can begin with a language-focused instruction, such as asking for “idiomatic speech as if it were a native speaker.” Further improvement comes from general techniques for writing prompts. Those general methods, known as prompt engineering and gathered in Claude Platform's Prompt engineering overview, carry over to multilingual work and improve the output there.